**Q: Hit Verify on our key and got "Connection failed". Is that what I think it is?**

Yes, the check didn't pass. When you click **Verify** beside a customer-managed encryption key (CMEK) in the Claude Console's **Encryption keys** list on Claude Platform, a passing check shows **Connected** and a failing one shows **Connection failed**. The Troubleshoot CMEK guidance covers the fixes, including those for AWS KMS.

One known cause is a key policy that dropped the `kms:EncryptionContext:anthropic:org_uuid` condition, since verification fails without it. Don't judge the result by CloudTrail alone, because each check of the key adds four expected access-denied errors there. Verification comes before attaching the key to a workspace, and attaching can't be undone.